Product shots for an online sneaker shop already live at web addresses. To draft alt text, the developer planned a small pipeline that fetches each picture, works out its file format and converts it into text before calling Claude.

None of those steps is needed for a hosted image. Vision in the Claude API accepts an image block whose `source` has `"type": "url"` and a `url` field. This form involves no base64 encoding and no `media_type`. Using the Python SDK:

```python
import anthropic

client = anthropic.Anthropic()
response = client.messages.create(
    model="claude-opus-5-6",
    max_tokens=16000,
    messages=[{
        "role": "user",
        "content": [
            {"type": "image",
             "source": {"type": "url", "url": "https://example.com/image.png"}},
            {"type": "text", "text": "Describe this image"}
        ]
    }]
)
```

The shop swaps in each product's address and adjusts the instruction in the text block. For a picture that exists only as a local file, the other source type, `"base64"`, carries the data inline.